**Q: Can an agent's own `allowed_domains` in Claude Managed Agents grant access to a site that our organization-wide domain restrictions leave out?**

No. The organization's list, set on the Console's Capabilities page (`https://platform.claude.com/settings/capabilities`), and the tool's own list are enforced together, and a site has to satisfy both. `web_search` returns only the results that both lists allow. `web_fetch` returns an error result when either list excludes the URL.

For `web_fetch` the check reaches past the address the agent asked for: any URL that a redirect leads to is tested as well. Suppose the agent requests a page on `docs.example.com`, which both lists allow, and it redirects to a host that only the tool's list allows. The organization's list excludes that destination, so the call ends in an error result.